**Refresh tools list (Claude connectors)**

**Refresh tools list** is the command that makes a new or edited MCP App entry point show up in Claude immediately. An entry point is the tool mark that lets people open an app from the Artifacts page, and changes to it can otherwise take up to about two hours to appear, even after a page reload. Go to claude.ai/customize/connectors/yours, select the connector, open the three-dot menu and click **Refresh tools list**. The refresh applies to your own account only, so other people can still wait for the change.